**I'm new to letting an AI click around in my browser. When Anthropic first released Claude in Chrome, did it say anything about where it's wise to use it and where not?**

It did. In the August 2025 pilot announcement, Anthropic recommended that users of Claude in Chrome begin with trusted sites and always be mindful of the data that's visible to Claude. It also advised against using the extension on sites that involve financial, legal, medical, or other types of sensitive information. For more, Anthropic directed users to a detailed safety guide in its Help Center.

The same announcement described the risk of prompt injection attacks, where malicious actors hide instructions in websites, emails or documents to trick an AI into harmful actions without the user's knowledge.